**Channel access and "can't reach" replies in Claude Tag**

Channel access in Claude Tag (Claude in Slack) comes from the channel's connections, the tools such as GitHub or Drive that an admin linked for it. That access belongs to the channel rather than to the person asking. When Claude says in a channel that it can't reach something, the likely explanation is that this channel wasn't granted that access.